# Decision guide: at which level should you change PR Steward?

PR Steward pushes commits to GitHub pull requests to handle review feedback, failing checks and merge conflicts. The **Claude Ship** page in your Claude organization's settings controls both where it runs and whether it runs, so start by picking the scope.

| Goal | Scope | Control |
| :- | :- | :- |
| Add a setup script, environment variables, or different network access | Organization | Select an organization-shared environment as **Default environment** under **Where it runs** |
| Use a different environment in one place | Repository | In the **Edit** dialog, click **Change** beside **Environment** |
| Turn PR Steward off | Organization | Click the **Steward** switch |
| Turn PR Steward off | Repository | Click **Edit** and set **Steward** to **Off** |
| Turn PR Steward off | Author | Add the GitHub username to **Excluded users** |

**Do you only want no new starts?** Any of the three off controls is enough. PR Steward stops starting on more pull requests, but it continues for a time on those that already carry the `claude-pr-steward-watching` label. When the change excludes one author, that period can last about a week.

**Do you want current work to stop as well?** Order matters. Remove the `claude-pr-steward-watching` label from the pull requests that the change covers, and turn PR Steward off afterward.

**Did you already turn it off?** Removing the labels now still stops PR Steward, with one exception: a GitHub organization that is linked to more than one Claude organization.